**Decision Guide: Which Hours and Rates to Trust in payroll-prep**

The payroll-prep skill in Anthropic's Small Business plugin tells Claude where each number in a payroll run should come from. The cases below cover the main choices.

**If hours are expected in Gusto,** call `list_time_records` for the period start and end, then branch on the `source` field before reading anything else:

- `native`: read the shifts, which have clock-in, clock-out and breaks.
- `third_party`: the records are timesheets, so call `get_time_sheet` on a timesheet's top-level id to get per-day lines.
- `none`: there are no hours here, so move to the spreadsheet upload path.

**If a punch is missing and the owner supplies it,** write it to Gusto with `record_time`. Only owner-stated times may be recorded, and they are shown to the owner first.

**If an uploaded sheet has totals and punches,** recompute from the punches even though the totals exist.

**If an uploaded sheet has totals only,** use them and say so. Anomaly checks that rely on punch times will not run, and the skill wants the owner to know which safety nets are off.

**If a timesheet shows a pay rate,** do not use it. Rates are taken from the payroll record, whether that is Gusto or QuickBooks Payroll. The skill regards a rate written on a paper timesheet as a note rather than a record.

**If a week crosses the 31st,** do not cut the pay period in two. Job costing sees hours in two months, but the worker gets one paycheck, so the period stays whole and the books sync handles the split. The skill identifies month end as the point where period boundaries matter most.